# Troubleshooting entry: setup stored the wrong tunnel domain (Claude Enterprise MCP tunnel)

**Situation.** An engineer deployed the tunnel stack, the containers that link private Model Context Protocol (MCP) servers to claude.ai. Afterward she noticed a typo: setup had been given `abc132.tunnel.anthropic.com`, while the tunnel's real domain is `abc123.tunnel.anthropic.com`.

**Can it be fixed?** Yes. When setup has stored a wrong domain or a wrong ID for a Claude Enterprise MCP tunnel, the stored value can be corrected.

**Is this a setup repair?** It is a separate procedure. Setup repairs cover two other actions: rerunning setup, and revoking a certificate authority (CA) that is unused. The CA is what signs the proxy's server certificate so that Anthropic can verify it.

**What else is worth checking?** Two areas are distinct from the stored value:

| Area | What it covers |
|---|---|
| Configuration | Proxy settings and chart values |
| Network requirements | Hostnames, ports, and forward proxy settings |

If the stored domain and ID are right and the connector still fails, these two areas are further places to look.

**How to confirm the fix.** Avoid pointing a browser or `curl` at the corrected domain. A tunnel domain takes requests only from Claude, so the outcome of such an attempt says nothing about whether the tunnel works. For a route named `docs` and a server path of `/mcp`, the connector URL is:

```
https://docs.abc123.tunnel.anthropic.com/mcp
```

Check that the connector under **Organization settings > Connectors** uses this URL, then exercise it from Claude.